**Our Mac users have standard accounts, not admin. I've always assumed that means Claude Desktop can't update without IT typing a password. Still true?**

Not if you deploy the right installer. In a third-party (3P) deployment, on a Mac where you installed the `.pkg` of Claude Desktop 7.37095.0 or later, a user with a standard account gets automatic updates with no administrator prompt.

macOS can still ask for an administrator's name and password in two situations. One is a Mac that several people use, where an update installed for one user leads to prompts for others. The other is a Mac with a bootstrap server or the admin console, until the app has downloaded that configuration once for the user.